Leaving a tool call open for minutes on the Claude Messages API creates no extra storage from the feature itself, provided the conversation isn't on a message thread. A `/v1/messages` request that declares the wait tool or includes `status: "running"` tool results is eligible for zero data retention, abbreviated ZDR. One qualification remains, which is that restrictions apply to Covered Models. This is the data retention status of the feature known as async tools.